**Getting back to work after a failed resume in Claude Code**

When a session chosen in Claude Code's resume picker won't load, there are up to three moves. Take the session ID from the error and run `claude --resume <session-id>`. If that fails identically and your version is older than v2.1.285, run `claude update` before resuming once more, since an unreadable transcript entry makes those older versions fail the resume. Should the session still not load, start a fresh one with `claude`. This sequence is the recovery path for the error `Couldn't resume the session.`